An email address can be verified without anything being sent to it, according to the listing of one plugin in the Claude marketplace. That same listing gives the EU as the place where the plugin is hosted. These two points, no sending to the checked address and EU hosting, come from the marketplace description of MailProbe, a plugin for verifying email addresses from Claude.